Managed Agents does not appear among the APIs listed for Claude's web fetch tool on Microsoft Foundry. That holds for deployments hosted on Azure and for deployments hosted on Anthropic. For each hosting type the single listed API is the Messages API, available with all models. Azure-hosted deployments have a further limit, supporting only the basic version `web_fetch_20250910`.